Reviewing a remote Claude session, a team lead named Olumide sees a blank text block inside a user's message and assumes the export dropped something. Nearby is text he doubts the user typed.

In transcripts from the Compliance API endpoint for retrieving remote session messages, the `added_as_context` field explains the blank. When it is true, `text` is empty because the server recognized the block, by its exact wording, as a note that a Claude app adds to a user's message for the assistant, and withheld it. The match is on text alone, so it does not prove an app wrote the block.

The reverse inference fails too. `added_as_context: false` does not mean the user typed the words: other added text, including some of the apps' notes, is exported in full. On assistant messages the field is always false.